**Billing and security replies in the ticket-triage skill: a comparison**

The `/ticket-triage` skill in Anthropic's customer-support plugin (in the anthropics/knowledge-work-plugins repository) categorizes, prioritizes and routes a support ticket, and it suggests a first reply to the customer. Two of its initial-response templates cover billing and security. Square brackets mark text to fill in or a line that applies only under a condition.

The billing template reads:

```
I understand billing issues need prompt attention. Let me
look into this for you.

[If straightforward: resolution details]
[If complex: "I'm reviewing your account now and will have
an answer for you within [timeframe]."]
```

The security template reads:

```
Thank you for flagging this — we take security concerns
seriously and are reviewing this immediately.

I've escalated this to our security team for investigation.
We'll follow up with you within [timeframe] with our findings.

[If action is needed: "In the meantime, we recommend
[protective action]."]
```

The two differ in where their conditions sit. A billing reply branches on complexity: a straightforward issue gets its resolution details in the first message, while a complex one gets a statement that the account is under review and a timeframe for an answer. The timeframe appears only in the complex branch.

A security reply has a fixed core: thanks for the report, immediate review, escalation to the security team, and findings promised within a stated timeframe. Its one conditional line is the interim protective action, which is recommended only if action is needed.

Because these templates are organized by category, the choice between them follows from categorization. The skill's first best practice is to read the full ticket before assigning a category, since context in later messages often changes the assessment.